# Architecture decision record: raising effort for the hard steps of a Claude API tutoring app

**Context.** Our tutoring sessions mix easy vocabulary drills with long proofs. The Claude API's effort parameter has several levels with cost-quality tradeoffs between them, and it interacts with thinking. Effort can be changed mid-conversation in two ways, both explained at `https://platform.claude.com/docs/en/build-with-claude/effort.md`.

**Candidates built on system messages.** We looked at two features:

1. Mid-conversation system messages can be appended on models that accept them (`https://platform.claude.com/docs/en/build-with-claude/mid-conversation-system-messages.md`).
2. Per-message effort uses a request that combines a system message with a beta header (`https://platform.claude.com/docs/en/build-with-claude/effort-per-message.md`).

**Decision.** We will prototype per-message effort, since effort is the setting we want to vary.

**Conditions before we commit.** The per-message effort page must answer these for us:

- Do our platform and model support it?
- Where must the system message go?
- When does a change take effect, and how long does it hold? This tells us whether the app has to do anything when the drills resume.
- Which errors and restrictions must the client handle?

**Related risk.** Lesson material is cached, so the implementer will also read `https://platform.claude.com/docs/en/build-with-claude/prompt-caching.md`. It covers what invalidates the cache, cache durations, concurrent-request timing, pre-warming and what pre-warming rejects, pricing benefits and implementation examples.

**Consequence.** If we adopt the feature, our requests will carry a beta header.